**Q: My coding agent keeps getting stuck polling a background build whenever it tries to list the members of Anthropic's Java SDK classes. What is it doing wrong?**

If it compiles and runs a separate reflection program to enumerate members, that step is the trap, and it should be dropped. In many environments the first build takes long enough to be moved to the background, which leaves the caller looping while it waits.

Have the agent find names in the Anthropic Java SDK (the Claude API client for Java) with `jar tf <anthropic-java-core jar> | grep -i <term>` or `javap -classpath <jar> com.anthropic.models....`, then write the real code straight away. A member name that turns out wrong produces a `cannot find symbol` compiler error, which shows exactly what to fix.